**The `with client.messages.stream(...)` block and span cleanup**

In the Claude Python SDK, the `with client.messages.stream(...) as stream:` block closes the message stream on exit, including when your code stops reading partway. Closing matters for OpenTelemetry tracing (in beta): an abandoned stream that is never closed leaves its request span open. When a stream is closed early, the span finishes with status UNSET rather than OK.

```python
with client.messages.stream(
    model="claude-sonnet-5-5",
    max_tokens=2000,
    messages=[{"role": "user", "content": "Write a haiku about distributed tracing."}],
) as stream:
    for text in stream.text_stream:
        print(text, end="", flush=True)
        break  # stop early; the with block closes the stream
```